# Reference card: the reach of `.claude/settings.local.json` in Claude Code

The project local file affects one person in one project. It ranks below managed settings, which an organization deploys, yet a few restrictive values placed in it are honored over managed ones.

```json
{
  "isolatePeerMachines": true,
  "crossSessionInbound": "hold",
  "useAutoModeDuringPlan": false,
  "syncClaudeAiSkills": false,
  "syncClaudeAiPlugins": false
}
```

## What the file can tighten

- **`isolatePeerMachines`**: `true` stands even when a managed source sets `false`. The `--settings` flag and `~/.claude/settings.json` can set it with the same effect.
- **`crossSessionInbound`**: `hold` or `refuse` in the local file is honored over any managed, `--settings` or user value that would let more messages through.
- **`useAutoModeDuringPlan`, `syncClaudeAiSkills`, `syncClaudeAiPlugins`**: `false` prevails even when the winning managed source sets `true`. Claude Code also accepts that `false` from `~/.claude/settings.json`, from `--settings` and from any managed source. Copying it into the shared `.claude/settings.json` achieves nothing, because a `false` there is ignored. `useAutoModeDuringPlan` carries a caveat: in some cases a user or local `false` doesn't apply, and the key's entry describes them.

## What the file can't loosen

Answering "Yes, and don't ask again" at a permission prompt saves an `allow` rule to the local file. That rule ranks no higher than an `ask` rule from a project or managed file, so Claude Code can prompt again for the same tool while such an `ask` rule exists.